**When I run a test against a telemetry destination in the Claude API, what actually shows up on my collector? And if it's down for a second, will Anthropic try again?**

Your collector receives exactly one span, named `anthropic.test`. The beta endpoint `POST /v1/organizations/telemetry_destinations/{destination_id}/test` sends it with the headers registered for that destination, then reports back what the destination answered.

There is no second attempt. The span goes out once, without retries, so a destination that is briefly unavailable at that moment shows up as a failed test. To confirm arrival on your side, search your telemetry backend for the span name `anthropic.test`.